**Editing CLAUDE.md mid-session in Claude Code**

The project-root and user-level CLAUDE.md files are read by Claude Code at session start and then held in memory. Editing either one during a session therefore keeps the cached prefix, the already processed start of the request, intact. To make Claude Code reload the files and pick up your edit, run `/clear` or `/compact`, or restart Claude Code.